Detecting sophisticated misuse of AI without Anthropic or any cloud provider keeping an enterprise's data is the combination Anthropic claims for one of its enterprise offerings. The arrangement in which neither party retains that data is called zero data retention, or ZDR. According to Anthropic, state-of-the-art misuse detection that stays compatible with ZDR is what Enterprise Frontier Safeguards (EFS) provides, and EFS had reached public beta as of November 23, 2026.